**Questions and answers about HealthEx for Claude**

*Which Claude marketplace plugin listed as HealthEx deals with medical information, and whose information is it?*

HealthEx connects Claude to health records, and the records are those of the person using it. The marketplace tagline addresses that person directly: "Connect your health records for personalized insights".

*What does HealthEx say the connection is for?*

According to its marketplace listing, the plugin enables personalized insights and proactive health management, and it does this through secure data access.

*How many tools come with it?*

There are nine tools, meaning named operations that the plugin provides to Claude.

*Which tool names match which kinds of health information?*

| Subject in the name | HealthEx tool |
|---|---|
| Allergies | `get_allergies` |
| Care plan | `get_care_plan` |
| Conditions | `get_conditions` |
| Health records | `get_health_records` |
| Immunizations | `get_immunizations` |
| Lab results | `get_lab_results` |
| Medications | `get_medications` |
| Vitals | `get_vitals` |
| Health data (search) | `search_health_data` |

*Is there a search tool?*

Yes. `search_health_data` is the one HealthEx tool named for searching, while the other eight all start with `get_`.

*Are medications and allergies covered by the same tool name?*

No, HealthEx lists them separately as `get_medications` and `get_allergies`. Lab results and vitals are also split, into `get_lab_results` and `get_vitals`, and `get_conditions` is distinct from `get_care_plan`.

*Where is the plugin found?*

The HealthEx page is at claude.com/marketplace/plugins/healthex, where an "Add to Claude" link opens in a new tab.